**Q: Moving a Python tool over to Claude in Amazon Bedrock. Which client class targets the `bedrock-mantle` endpoint, and does the call itself look familiar?**

Use `AnthropicBedrockMantle`, imported from `anthropic` after running `pip install -U "anthropic[bedrock]"`. Give it a region through `aws_region`, then call `client.messages.create` with `model`, `max_tokens` and `messages`, the same request shape as the Claude API. The example below uses the model ID `anthropic.claude-opus-5-5` and prints the first text block of the reply. Since no credentials are passed, the client uses `AWS_BEARER_TOKEN_BEDROCK` if set, and otherwise its AWS credential chain.

```python
from anthropic import AnthropicBedrockMantle

client = AnthropicBedrockMantle(aws_region="us-east-1")

message = client.messages.create(
    model="anthropic.claude-opus-5-5",
    max_tokens=1024,
    messages=[{"role": "user", "content": "Hello, Claude"}],
)

print(next(block.text for block in message.content if block.type == "text"))
```